# Briefing for Client Developers: What Zoom Scribe Accepts and Returns

**Where the details come from.** Anthropic's knowledge-work-plugins repository on GitHub includes a partner-built Zoom plugin, and its scribe skill carries an API reference for Zoom AI Services Scribe, Zoom's transcription API. All paths are relative to `https://api.zoom.us/v2`. The reference treats two Zoom pages as canonical: the docs overview at https://developers.zoom.us/docs/ai-services/scribe/ and the OpenAPI JSON at https://developers.zoom.us/api-hub/ai-services/methods/endpoints.json.

**The synchronous call.** `POST /aiservices/scribe/transcribe` has two required top-level fields, `file` and `config`. Fields commonly set inside `config` are `language`, `word_time_offsets`, `channel_separation`, `timestamps`, `output_format`, `profanity_filter` and `diarization`. A client parsing the reply will find four keys: `request_id`, `duration_sec`, `model` and `result`.

**The read calls for batch jobs.** Three GET endpoints report on batch work.

| Endpoint | Query parameters | Response keys |
|---|---|---|
| `GET /aiservices/scribe/jobs` | `state`, `page_size`, `next_page_token` | `jobs`, `next_page_token` |
| `GET /aiservices/scribe/jobs/{jobId}` | none listed | `job_id`, `state`, `submitted_at`, `summary` |
| `GET /aiservices/scribe/jobs/{jobId}/files` | `page_size`, `next_page_token` | `files`, `next_page_token` |

**Patterns to note.** Both list endpoints use the same paging pair, `page_size` and `next_page_token`, and on both of them `next_page_token` is a query parameter as well as a response key. Only the job list accepts `state` as a query parameter. The status and file endpoints identify the job through the `jobId` path parameter, which is written in camel case, while the response key for a job's identifier is written `job_id`.